Having Claude run code in a secure sandbox is the job of the Claude API's code execution tool. Its first beta, on May 22, 2025, ran only Python; the v2 beta of September 2, 2025 took its place with Bash commands and direct file manipulation, including writing code in other languages. To upload a file and refer to it from that tool or from the Messages API, developers use the Files API, whose beta also began on May 22, 2025.